How far back will the Claude Messages API search for an earlier cache entry? With a `cache_control` breakpoint on block 50 of a text-only prompt, it tests block 50 first and goes no lower than block 31, for 20 checks in total. Finding no match, it stops, or it picks up again at the next explicit breakpoint if the request has one. This per-breakpoint limit in Claude prompt caching is the 20-block lookback window.